# Common misconceptions about Fable limit resets

Eligible paid Claude plans receive Fable limit resets as part of the Claude Fable 5.2 launch on November 9, 2026. Here are five beliefs about them that are wrong, with corrections.

**"A reset gives me a bigger limit."** Limits stay the same size, and so does the cap of 50% of weekly usage limits on Fable models. What comes back is usage you already spent, which lets you keep working within the existing limits.

**"It wipes my weekly usage to zero."** Only the portion spent on Fable 5.2, Fable 5.1, and Fable 5 is returned. Someone at 80% for the week, made up of 50% on Fable and 30% on other Claude models, ends up at 30%.

**"It never helps with other models."** It does in one place. If the account has a five-hour limit, that whole window is refilled, including what other models consumed.

**"Every account gets the five-hour refill."** Verified Ultra accounts have no five-hour limit, so for them the weekly limit is the only thing a reset touches.

**"The reset is mine to keep, sell, or hand over."** A reset has no cash value and can't be transferred to anyone else. If you cancel or downgrade while it is still unused, it is no longer available. Anthropic may also remove resets in cases of fraud, abuse, or violation of its terms.